**Q: My understanding is that Runlayer can trace unapproved AI use all the way to a specific person and a specific tool call, not just flag that some app is in use. Is that right?**

That matches what Runlayer says. Its feature for this is called Shadow AI Discovery, where "shadow AI" refers to unsanctioned AI use in the organization. According to Runlayer's Claude Marketplace listing, the feature detects that use continuously rather than as a one-time check. The detection goes down to individual MCPs and individual tool calls, and it comes with full user attribution, so the activity is tied to the user behind it. Shadow AI Discovery is one of the features of Runlayer, an AI security and enablement platform powered by Claude.